Ray needs a refrigeration technician, and one applicant's resume lists a certification without saying which level. It's a must-have, so Ray is ready to toss the application.

The hiring-screener skill in Anthropic's small-business plugin sends it somewhere else. A dash marks a criterion the resume doesn't address, and any candidate with dashes on must-have or heavily weighted criteria goes into a "cannot assess" band instead of the rejection pile. The skill's fair-screening reference says these cases are usually a two-line email away from a decision:

```
Hi Marcus — quick question before we go further. Does your EPA 608
certification cover Universal? Wasn't clear from your application.
Thanks, Ray
```

The reference states, "People who are bad at resumes are not bad at the job." It claims this band is where a small business out-hires a company with an applicant tracking system, and calls losing it to a formatting problem a real cost.